**Self-test: spotting 1.x upgrade work in a project that uses the `anthropic` Python SDK**

Each item describes a project on 0.x. Decide whether it needs attention before moving to 1.x.

**1. `tox.ini` lists a `py39` environment.**
It needs attention. Version 1.x has a minimum of Python 3.10, and `py39` signals a 3.9 floor. So do `3.9`, `requires-python`, `python_requires` and `python-version` in manifests, CI config, `noxfile.py`, `.python-version` or a `Dockerfile`.

**2. Tests intercept Claude API calls with `respx`.**
This is affected. The SDK's HTTP layer in 1.x is `httpx2`, so a mocking tool that patches `httpx` silently stops seeing SDK requests. Matches for `pytest_httpx`, `httpx_mock`, `vcr` and `MockTransport` raise the same concern.

**3. Sentry is configured with `HttpxIntegration`.**
The same cause applies: this instrumentation patches `httpx` and loses sight of SDK traffic without a warning. OpenTelemetry's `HTTPXClientInstrumentor`, from `opentelemetry.instrumentation.httpx`, behaves likewise.

**4. A worker constructs `AsyncAnthropicBedrock()` with no arguments.**
Review it. Both this client and `AnthropicBedrock` may depend on the region fallback from 0.x.

**5. An agent sets `compaction_control`.**
Check it. That name marks client-side compaction in the SDK's tool runner, one of the call patterns to examine for 1.x.

**6. A helper tests `isinstance(result, Stream)`.**
The answer depends on the target. Checks against `Stream` or `AsyncStream` matter when they are aimed at message streams.

**7. A script calls `.parse(` on a date string.**
Leave it. The pattern of interest is `messages.parse(stream=...)`, an SDK parse call that passes `stream=`.